**"The most utilized new tool I've seen"**

Writing, brainstorming, research and problem-solving were among the activities for which GitLab team members reported turning to an AI tool that the company had adopted internally. GitLab's Taylor McCaslin called it "the most utilized new tool I've seen." The tool was Claude, provided to team members through Claude for Work, according to Anthropic's Claude Enterprise case study on GitLab.